To say how much user value a particular pull request produced, a company has to link engineering output to product results. One plan for this ran in steps: connect pull requests and deployments to "work items" (planned work), connect those to A/B tests and rollouts, and then trace the value back. Niklas Gustavsson, Chief Architect and VP of Engineering, described this as Spotify's idea, still being built, for relating AI productivity to user value and revenue, in his Office Hours interview with Boris Cherny.